**Q: What do the last four checklist items in the claude-for-legal policy-starter skill actually cover?**

The policy-starter skill in Anthropic's ai-governance-legal plugin lists ten possible sections for a draft AI usage policy, and items 7 to 10 are as follows. Incidents and reporting covers what counts as an AI incident, how to report it and who handles it. Enforcement covers what happens when the policy is violated, with a link to the disciplinary framework. Review cadence and ownership covers how often the policy gets updated, who owns updates and how changes are communicated. The Glossary defines terms such as GenAI, approved tool, high-risk use, consequential decision and confidential data.